Dismissing a session is how an administrator responds when Claude Managed Agents risk detection has flagged an agent by mistake. The command is in the menu (⋯) on the session's row among the agent's findings: open that menu and click **Dismiss session**. A dismissal can't be undone. The evidence for the flag is available under **From the transcript** in the expanded finding.